Availability of server-side fallback, the feature that retries a refused request on another Claude model, covers two platforms: the Claude API and Claude Models on Google Cloud (Anthropic managed). It is in beta on both, under the header `server-side-fallback-2026-07-01`. Ten models are supported:

- Opus: `claude-opus-5`, `claude-opus-5-5`, `claude-opus-5-6`
- Sonnet: `claude-sonnet-5-5`, `claude-sonnet-5-6`
- Fable: `claude-fable-5`, `claude-fable-5-1`, `claude-fable-5-2`
- Mythos: `claude-mythos-5-1`, `claude-mythos-5-2`